To learn how much of a prompt was cached on a Claude API request, split its tokens into three billing groups: those stored for later reuse (roughly 1.25× the normal input price), those reused from an earlier request (a discount that depends on the model), and those handled at the ordinary rate. The response gives these counts as `cache_creation_input_tokens`, `cache_read_input_tokens` and `input_tokens` respectively, all inside the `usage` object.